**Who sent it, and who it was meant for**

A reviewer at a used-bookstore marketplace asks what Anthropic checks when the pricing worker's EKS pod presents its token. The developer knows the worker's name is involved but suspects there is more.

Under Workload Identity Federation (WIF), the federation rule's `match` block for EKS tests two claims:

```json
"match": {
  "subject_prefix": "system:serviceaccount:inference:inference-worker",
  "audience": "https://api.anthropic.com"
}
```

`subject_prefix` is compared with the Kubernetes `sub` claim, which has the form `system:serviceaccount:<namespace>:<service-account-name>`. `audience` requires a token issued for `https://api.anthropic.com`.

The second test has a consequence for the Pod spec. The default token from IAM roles for service accounts (IRSA) carries `sts.amazonaws.com`, which is for AWS API calls, and shouldn't be reused. The pod needs a dedicated projected service-account token with the Anthropic audience.